Warnings about UDP receive buffer sizes, which cloudflared might log in an MCP tunnel stack on Claude Platform (research preview), are a QUIC tuning hint. They are not errors. If the tunnel won't connect, turn to the common causes instead: a `TUNNEL_TOKEN` that is missing, expired or copied incorrectly, or a firewall blocking outbound TCP/UDP on port 7844 to the tunnel edge.